# How to let an MCP App widget join the supersession election when its server key is slow

Claude mounts a new iframe every time it calls a tool that renders an MCP App, so several copies of one widget can be live in a conversation. In the supersession pattern, the server stamps each tool result with an election key (`createdAt` and `seq` in `structuredContent`), each copy announces its key on a `BroadcastChannel`, and older copies disable themselves. The basic `toolresult` listener announces only once the event arrives. These TypeScript steps, for the `@modelcontextprotocol/ext-apps` SDK, let a widget take part even when the event is slow.

**1. Replace the listener with one that resolves a promise.** Here `app` is your `App` instance and `CartResult` is the shape your server returns.

```ts
let resolveServerKey!: (k: { orderKey: number; seq?: number }) => void;
const serverKeyReady = new Promise<{ orderKey: number; seq?: number }>(
  (r) => (resolveServerKey = r),
);

app.addEventListener("toolresult", (params) => {
  const sc = params.structuredContent as CartResult | undefined;
  if (sc?.items) items = sc.items;
  if (sc && Number.isFinite(sc.createdAt)) {
    resolveServerKey({ orderKey: sc.createdAt!, seq: sc.seq });
  }
});
```

**2. Race that promise against a short timeout after `connect()`.** Put this block below the definition of `announce()`, the function that posts your key, so the channel is initialized before it is used.

```ts
const serverKey = await Promise.race([
  serverKeyReady,
  new Promise<null>((r) => setTimeout(() => r(null), 1000)),
]);
orderKey = serverKey?.orderKey ?? Date.now();
seq = serverKey?.seq;
keyFinalized = true;
announce();
```

**3. Handle a key that shows up after the timeout.** Adopt the server key, recompute `superseded` against the peers already heard from, and announce again so siblings update their view of this instance. Recomputing can turn a superseded instance live again.

The `Date.now()` fallback is a client timestamp, and it must never be compared against a server key.